**Running a web search with domain lists (TypeScript Agent SDK)**

An agent that has a question to look up online sends a search string and gets formatted results back. In the TypeScript Agent SDK the tool for this is `WebSearch`. The search string goes in `query`, which is mandatory, and domain lists can be attached through the optional string arrays `allowed_domains` and `blocked_domains`:

```typescript
const input: WebSearchInput = {
  query: "ripgrep multiline search",
  allowed_domains: ["example.com"],
};
```